Genome-wide association studies (GWAS), single nucleotide polymorphism (SNP) arrays, and genome sequence, transcriptomic, epigenomic and gene expression data all count as large-scale data. NIH-funded research that generates large-scale genomic data, whether human or non-human, and subsequent research using it, fall under the NIH Genomic Data Sharing Policy. That description is given in the example text at 10.1.11 of `FDA-Clinical-Protocol-Template.md`, an asset of the clinical-trial-protocol skill in Anthropic's anthropics/healthcare repository.